The result of `client.files.list()` in the Anthropic Python SDK is meant to be iterated directly. A `for` loop over it covers every page of files in the Claude Files API, since the SDK auto-paginates. Its `.data` attribute behaves differently and holds the first page alone, so use it only when one page is what you want. Listing is free, and `client.files` works with no beta header on SDK 0.124.0 or later.

```python
import anthropic

client = anthropic.Anthropic()

for f in client.files.list():
    print(f"{f.id}: {f.filename} ({f.size_bytes} bytes)")
```